Two developers at a consulting firm are starting separate Zoom projects. One is building a nightly job that runs across the company's whole Zoom account with nobody logged in. The other is building a tool that does things for each person who connects it. They ask whether both should obtain tokens the same way.

The token troubleshooting guide in the Zoom plugin, a partner-built Claude plugin in Anthropic's knowledge-work-plugins repository, lists choosing the correct OAuth grant among its common fix patterns. A grant is the way an app obtains its access token. The guide advises Server-to-Server (S2S) OAuth for backend automation across an account, and User OAuth when acting on behalf of users.

The nightly job fits S2S OAuth, and the per-person tool fits User OAuth. The guide points to the zoom-oauth skill for understanding which grant type is in use and why.